During a migration, Wen, an administrator at a game studio, plans to remove the connection that ships Claude API trace data to a collector, run some tests, and then bring the same connection back the next morning. She assumes there is a recycle bin somewhere.

There isn't one. In the Claude API, that connection is a telemetry destination, and the beta organization endpoint `DELETE /v1/organizations/telemetry_destinations/{destination_id}` removes it permanently, along with its workspace list. After the call succeeds, the destination can't be read, it no longer appears when destinations are listed, and it can't be restored. Because Wen won't be able to look the destination up afterward, she should record anything she needs about it, such as which workspaces it covered, before she deletes it, and should treat deletion as final rather than as a pause.